**`waitingFor` in `claude agents --json`**

`waitingFor` is a field in the JSON that Claude Code prints for `claude agents --json`. It is present when the entry's `status` is `waiting`, and it states what the session is blocked on. Its values are:

- `permission prompt`, for an approval
- `input needed`, for a question from Claude or an input request from an MCP server
- `sandbox request`
- `worker request`
- `dialog open`

The command belongs to agent view, which is in research preview.